A valid model ID, a positive integer and a non-empty array are the three things to verify before a call to the Claude API goes out. They belong in `model`, `max_tokens` and `messages` respectively, and all three parameters are required. Omit one and the API responds with HTTP 400 and the type `invalid_request_error`; this up-front check is the recommended remedy for that status.